**Which Compliance API calls give me groups and who's in them?**

Three endpoints cover groups in Claude Enterprise. `GET /v1/compliance/groups` lists both role-based access control (RBAC) groups and groups provisioned through SCIM (System for Cross-domain Identity Management). Get Compliance Group returns one group by ID. `GET /v1/compliance/groups/{group_id}/members` lists a single group's members:

```bash
curl --fail-with-body -sS -G \
  "https://api.anthropic.com/v1/compliance/groups/rbac_group_01P9qRsTuVwXyZa2BcDeFgHjK/members" \
  -H "x-api-key: $ANTHROPIC_COMPLIANCE_ACCESS_KEY" \
  -H "anthropic-version: 2026-10-21"
```

Both list endpoints accept the same `limit` and `page` parameters as the organization users endpoint. When `has_more` is `true`, send `next_page` back unchanged as `page`. The members call requires `read:compliance_user_data`, while the other two require `read:compliance_org_data`.